**The logs say only `Authentication failed`**

An on-call engineer finds a `401` `authentication_error` in the logs of a job that federates through Okta to the Claude API. The message does not say what went wrong, since this Workload Identity Federation response is opaque. The reason for the denial is visible in the Claude Console instead. Opening `https://platform.claude.com/keys/workload-identity?tab=history` brings up the authentication history page, where it can be read.